`client.user_profiles.create` and `client.messages.create` work as a pair in the Python SDK for end-customer attribution on the Claude API. The first registers the customer as a user profile, and the second sends a Messages request with `user_profile_id` set to the profile's `id`.

```python
profile = client.user_profiles.create(
    name="Example Corp",
    access_type="passthrough",
    external_user_details={"reference_id": "cust-123"},
)
message = client.messages.create(
    model="claude-opus-5-6",
    max_tokens=16000,
    messages=[{"role": "user", "content": "Hello"}],
    user_profile_id=profile.id,
)
```

Register each customer once and keep the ID, because the create call isn't idempotent.